The `type` value `anthropic` marks a Skill entry in a Claude Messages API request as one that Anthropic pre-built and maintains. Such Agent Skills are available to all users, and their IDs are short names: `pptx`, `xlsx`, `docx`, and `pdf`. The entry goes in `container`, and the code execution tool goes in `tools`. In Python:

```python
container={
    "skills": [{"type": "anthropic", "skill_id": "docx", "version": "latest"}]
},
tools=[{"type": "code_execution_20250825", "name": "code_execution"}],
```